An inventory assistant kicks off a slow warehouse audit. In one response, Claude asks both to pause for the audit and to look up a product's price. The developer's loop sees the pause request and sleeps, so the price lookup sits undelivered for minutes.

The audit is an async tool call on the Claude Messages API, answered earlier with a `running` result, and the pause request is a call to the `wait` tool. Holding a wait call means leaving it unanswered until a running call finishes. Anthropic's example Python loop holds it only when `wait` is the sole call in the response and a call is running. When Claude calls `wait` together with another tool, the loop answers every call right away, because holding the wait call would delay the other tool's first result. Here the assistant should answer both `wait` and the price lookup immediately, in one message.